Kofi, a freelance developer, has a bug fix ready for an official Model Context Protocol (MCP) SDK and a rewritten tutorial page to go with it. He has held both back because he is not sure whether submitting them means signing over his copyright.

It does not. The MCP project takes contributions with no copyright assignment. What varies is the license, which depends on the kind of contribution. Code and specification contributions are made under the Apache License 2.0, so his SDK fix falls under that license, as would a change to the MCP specification. Other documentation is contributed under CC-BY-4.0, which is the license for his tutorial. For the exact terms, Kofi should read the project's General Project Policies, which are the governing text on licensing and intellectual property.